**Q: I'm fairly new to this. When I start a Cowork task from the Claude app on my phone, how do I point it at my computer, and could it open folders without asking?**

Pick your computer under "Devices" when you start the Cowork task in Claude Mobile. Claude asks before it uses a folder. For this to work, the computer has to be awake with Claude Desktop open. On Team and Enterprise plans there's a further requirement: Computer access, also called Remote control, must be turned on for your organization. Starting tasks this way is part of Cowork in the cloud, which organizations with the HIPAA configuration applied can't use.